A concert ticketing company already lets its agents use the tool service at `mcp.example.com`. A second service for seat maps has appeared at `seats.mcp.example.com`, and the developer assumes that the first permission extends to it. Saving the agent fails.

Self-hosted Claude Managed Agents matches Model Context Protocol (MCP) servers, which give agents their tools, by exact hostname. A listed hostname doesn't cover its subdomains, so each host needs its own entry under `mcp.allowed_hostnames` in the settings file. This file already has an `mcp` section, so the developer edits that one:

```yaml
mcp:
  allowed_hostnames:
    - mcp.example.com
    - seats.mcp.example.com
```

After editing, the developer applies the change. Once it is applied, the agent can be saved with the seat map server's URL.